**Q: Someone told me I can order Domino's pizza from inside Claude. Is that a real thing, and does it work everywhere?**

It is real, but it does not work everywhere. The Claude marketplace on claude.com lists a plugin called Domino's India, described as a "Domino's India ordering MCP (India only)". Its listing says you can discover, customise and order your favourite Domino's meals without leaving the conversation with Claude. The country limit is stated plainly, so the plugin is meant for ordering in India and not for Domino's in other countries. The marketplace page offers an "Add to Claude" button for adding it.